During a code review, Daniel sees that a colleague wrote a function to change an item already attached to an agent session. The function sends a PATCH request, out of habit from other web services. Daniel wants to confirm the method before he approves the change.

In the Claude API beta, the operation is Update Session Resource, and its method is POST. It acts on one session resource (a GitHub repository, a file or a memory store), identified in the path:

```
POST /v1/sessions/{session_id}/resources/{resource_id}
```

Daniel asks his colleague to change PATCH to POST and to keep the `{resource_id}` segment. That segment matters because Add Session Resource also uses POST, on the shorter path `/v1/sessions/{session_id}/resources`. The resource ID at the end of the URL is what distinguishes the update endpoint from the add endpoint.